**Claude is the reader of your browser error strings**

A status page hangs for 30 seconds and the browser automation gives up. Whatever string your application returns becomes Claude's information about that failure, and Claude adjusts its next move according to it. `Error: Navigation to https://example.com/status timed out after 30 seconds. The page may be unavailable.` offers usable detail, whereas `Error: navigation failed` offers none. Specific wording of this kind goes in the text `content` of the error result for the Claude API's browser use tool, `browser_toolset_20260801`.